**Q: Has any company just asked Claude Tag to plan its own rollout? How did that go?**

The AI-native law firm Moritz did, according to Anthropic's November 2026 Claude Tag guide for startups. Co-founder and CTO Stefan Mandaric asked Claude Tag, which works inside Slack, to recommend use cases for each team. Fifteen minutes later it had read the firm's Slack channels, Linear issues, Notion SOPs, Drive and Metabase dashboards, and it had published 25 recommendations. Mandaric summed up the result this way: "18 of 25 worked with no further setup. That became our rollout plan."